Inside a translation plug-in for e-commerce sites sits a lookup table that maps each cloud to its own spelling of the Claude Haiku 4.5 name: one entry has a date after a hyphen, another has it after an at sign. The maintainer expects the same mess for the next model.

For Claude Haiku 5.5, four of those rows collapse into one value, `claude-haiku-5-5`:

- Claude Platform on AWS, previously `claude-haiku-4-5`
- Microsoft Foundry, previously `claude-haiku-4-5`
- Claude Models on Google Cloud, Anthropic managed, previously `claude-haiku-4-5-20251001`
- Claude Models on Google Cloud, Google managed, previously `claude-haiku-4-5@20251001`

The two Google Cloud options, which differed before, now match. Amazon Bedrock still needs its own rows, since its IDs include `anthropic.`; Claude Platform on AWS and Amazon Bedrock are separate entries in the table.